The `renew_before` key under `inference.credentials` (`CMA_INFERENCE__CREDENTIALS__RENEW_BEFORE`) is a margin before token expiry on a self-hosted Claude Managed Agents server that uses `oauth_exchange` for its model gateway. The server caches a token, quits using it once only that margin remains, and obtains a replacement for the next model call. The default is `90s`. A token whose validity is shorter than the margin is refused, so the value has to be lower than your tokens' lifetime.

```yaml
inference:
  credentials:
    supplier: oauth_exchange
    renew_before: 30s
```